**Our monorepo is huge and honestly pretty messy. Hundreds of thousands of lines, lots of packages. Has Anthropic put out anything on keeping Claude Code useful at that size?**

It has. The on-demand webinar "Claude Code Advanced Patterns: Subagents, MCP, and Scaling to Real Codebases" includes context strategies meant to keep Claude Code effective in "large, messy, real-world codebases." For large repositories, Anthropic lists three strategies the session teaches. The first is structuring the CLAUDE.md file for monorepos. The second is managing context windows across hundreds of thousands of lines of code. The third is keeping Claude focused on the task at hand.